A doctoral student in neuroscience is building her literature review around one published mouse study. Before citing it a dozen times, she wants to know whether the authors' numbers actually hold up, and recomputing every test by hand would eat her week.

Claude in Claude.ai fits this job because it can parse a manuscript while running statistical analyses on raw data. She uploads the paper together with the authors' supplementary data files and asks Claude to extract every statistical claim and rerun each analysis on that data. Comparing the reported results with the recalculated ones shows her whether the study's conclusions are supported by its data. Working through the verification also teaches her what to watch for when she assesses research methods in other papers.